**Q: I'm opening the Zoom Video SDK WinForms sample for the first time. How is it organized, and which file does what?**

The UI Integration Guide for Zoom Video SDK Windows, part of the Zoom plugin in Anthropic's knowledge-work-plugins GitHub repository, describes the sample `videosdk-windows-dotnet-desktop-framework-quickstart` as two projects for WinForms.

`ZoomVideoSDK.Wrapper` is the C++/CLI bridge, the layer that lets C# reach the native C++ SDK. Its `ZoomSDKManager.h` holds the managed class definition, and `ZoomSDKManager.cpp` holds the bridge between native and managed code.

`ZoomVideoSDK.WinForms` is the C# application. In it, `ZoomSDKInterop.cs` is the high-level C# wrapper, `MainForm.cs` contains the UI and event handlers, and `Program.cs` is the entry point. The guide lists both folders under `C:\tempsdk\videosdk-windows-dotnet-desktop-framework-quickstart\`.